**Troubleshooting: test email fails against an internal SMTP relay on Kubernetes**

**Symptom.** You run self-hosted Claude Managed Agents on Kubernetes and have added the mail settings for risk detection alerts. The test command, which reports whether the SMTP server accepted the message, fails:

```bash
kubectl -n cma-server exec deployment/cma-server -- /usr/local/bin/cma-server check-mail \
  -config /etc/cma-server/config.yaml -to user@example.com
```

**Check the requirements first.** Every server must be on a release that includes risk detection. The relay must offer STARTTLS, and the Managed Agents server must reach it directly on port 587 unless you set a different port. The relay's certificate must also be one that the server trusts. If your own certificate authority (CA) issued it, the server needs that CA's certificate.

**Add the CA.** Look at `server.trustedCA.configMapName` in your values file.

- *The value is set.* Add the certificate to the `ca.pem` in the ConfigMap that it names. Other connections can use that ConfigMap, so add to it and keep the value as it is.
- *The value is not set.* Create a ConfigMap from your `ca.pem` file, and then set `server.trustedCA.configMapName` to `cma-trusted-ca`:

```bash
kubectl -n cma-server create configmap cma-trusted-ca --from-file=ca.pem
```

**Restart.** The server must be restarted after a CA change, in the same way as after a change to the email settings. On Kubernetes, follow the procedure for applying a change to the settings file. A risk detection check that is in progress fails when the server restarts.

**Verify.** Run `check-mail` again, once for each recipient, with that recipient's address in place of `user@example.com`.